`tool_use` and `tool_result` are the two content block types that carry a tool call and its outcome on the Claude API. A `tool_use` block is Claude's structured call, and it adds tokens in both API requests and API responses. A `tool_result` block holds the output that the application sends back, and it adds tokens in requests. A `tool_use` block looks like this:

```json
{
  "type": "tool_use",
  "id": "toolu_01A09q90qw90lq917835lq9",
  "name": "get_weather",
  "input": { "location": "New York, NY", "unit": "fahrenheit" }
}
```